The morning-note skill in Anthropic's anthropics/financial-services repository accepts "no news" as a valid morning note and suggests wording for it: "nothing material overnight, maintaining positioning". It also tells Claude to time-stamp its takes. The example it gives is a note written at 6am, which should mention that pre-market conditions may change by the time the market opens.